**I'm trying to understand Perplexity's paid lineup as Anthropic described it. With Claude 3 Opus available, what was the case for choosing Claude 3.5 Sonnet?**

Speed and price. Anthropic's customer story about Perplexity said Claude 3.5 Sonnet offered intelligence similar to Claude 3 Opus while being 2x faster than Claude 3 Opus. It argued that this performance boost, combined with cost-effective pricing, made Claude 3.5 Sonnet ideal for complex, context-sensitive tasks. Perplexity, the conversational answer engine, let paid users choose between the two models, and the story listed "2x faster response times with Claude 3.5 Sonnet" among its headline results.